Cancel first, then wait: that order lets a Python webhook-triggered worker for Claude Managed Agents (beta) stop cleanly on a self-hosted machine. An item in progress may hold memory files that changed and store directories that are still on disk. Cancellation prompts the upload and removal, and the process stays alive until they finish.

```python
for task in inflight:  # tasks still running work items
    task.cancel()
await asyncio.gather(*inflight, return_exceptions=True)
```

Anthropic's sample handler wraps these lines in an async function named `shutdown()`.